Requests reach Hannah, a product manager, through mail, meeting invites and chat threads, and every morning she worries that one slipped past her.

Anthropic's productivity plugin, in the knowledge-work-plugins repository, has a command for this. `/update --comprehensive` deep scans email, calendar and chat, flags missed todos and suggests new memories, meaning additions to what Claude knows about her workplace. The README presents it as a morning sync:

```
You: /update --comprehensive

Claude: [Scans email, calendar, and chat for new action items]
        [Flags: "Budget proposal review is due tomorrow — still open"]
        [Suggests: "New person mentioned in 3 threads: Jamie Park,
         Design Lead — add to memory?"]
        [Updates stale tasks and fills memory gaps]
```

In that example, Claude flags an open task due the next day and asks whether to add a newly mentioned person to memory.